**Narrowing cost to certain users, channels or models**

One hundred items is the ceiling for every array parameter of the Claude API's legacy Get Cost Over Time report, including the `group_by[]` dimensions. Within that cap, a Claude Enterprise organization with a `read:analytics` key can narrow its cost data in several ways. Tagged user IDs go in `user_ids[]` to select people, and usage that came from particular Slack channels is selected with `slack_channel_ids[]`. All models are covered unless a subset is named in `models[]`.

```
GET /v1/organizations/analytics/cost_report?starting_at=2026-03-01T00:00:00Z&slack_channel_ids[]=<Slack channel ID>&models[]=<model>
```